**Q: I installed the package Cowork was complaining about in Claude Desktop on Ubuntu, but the same message is still on screen. Did the install not work?**

It probably worked, and the app just hasn't looked again. The Claude desktop app on Linux (in beta) checks Cowork's requirements only once, at launch. Cowork is the part of the app for longer agentic work, and on Linux it runs tasks in a virtual machine hosted with QEMU and KVM.

For any missing-requirement message, the routine is the same: read which requirement it names, fix that, then restart the app so the check runs again. If the fix was joining the `kvm` group, log out and back in as well.